chDB is a plugin that appears in Anthropic's Claude plugin marketplace. Its listing lives at claude.com/marketplace/plugins/chdb, and the page carries the label "Anthropic verified" next to the plugin's name. The same listing also offers a "View source" link under the heading "Plugin source", pointing to the plugin's source.